`CLAUDE_CODE_WEBFETCH_CACHE_TTL_MS` changes how long Claude Code's WebFetch tool reuses its copy of a page. WebFetch is the tool Claude uses to look something up on a web page, and unless this setting is changed, it reuses a copy for 15 minutes. During that time, Claude may describe the page as it was before a recent change.